**Q: Regulatory affairs here. If Claude references FDA guidance in a trial protocol, can I assume it found everything relevant?**

Don't assume that. Claude may miss relevant documents, so search the FDA's guidance yourself in addition to what Claude turns up.

For the guidance Claude does use in a clinical trial protocol, ask it to link to the document and quote it. That lets you check the original directly. A line in your prompt asking Claude to link and quote the FDA guidance it uses covers this.

The draft itself is not medical, legal or regulatory advice, so it should also go through clinical, regulatory and legal review.